**Q: My company just claimed our email domain for Claude Enterprise. I've never been set up in our company login system. Can I still get into the new workspace once my personal account closes?**

Not until you're added. After an Enterprise domain claim, you sign in to Claude through your organization's single sign-on (SSO), which depends on its identity provider (IdP), the system behind your company's login page. A person who isn't in that IdP won't be able to sign in to the Claude Enterprise workspace after migration. The fix sits with your IT admin, who has to add you. Ask them to do it before the claim deadline shown in your email and in-product notification.